During code review at a wholesale florist, a PHP developer spots a loop that gathers Claude's settings across Slack. It fetches each workspace, grabs the ID beginning with `slws_`, and passes it to the call that lists channels. It looks natural, and it is the wrong value.

In the Claude Tag API, a beta restricted to Claude Enterprise organizations, `slws_` is the API's own ID for a workspace. List Slack Channels expects Slack's ID for the workspace instead, a value such as `T01ABCD2EFG`. It is found in the workspace's `slack.workspace_id` field, whose spelling varies by SDK: `slack.workspaceID` in PHP, `slack.workspaceId` in Java, and `Slack.WorkspaceID` in C# and Go.

The fix is to send `slack.workspaceID` from each result of List Slack Workspaces, with `includeInherited` set to `true`. The `slws_` ID still matters later, for matching the workspace targets of Bundles (named sets of access).